# How to validate, fill and verify a non-fillable PDF form with the pdf skill

These steps come from FORMS.md, the form-filling guide of the pdf skill in Anthropic's anthropics/skills repository. They apply to a PDF without fillable form fields, and they begin once fields.json exists. That file lists each field's label box, entry box and the text to enter.

**Validate the bounding boxes.** The guide tells Claude always to do this before filling:

```
python scripts/check_bounding_boxes.py fields.json
```

The script looks for two problems. One is bounding boxes that intersect, which would cause overlapping text. The other is entry boxes too small for the font size specified for them.

**Fix what was reported.** Any errors have to be corrected in fields.json before Claude proceeds to the next step.

**Fill the form.** Pass the original PDF, the fields file and an output path to the fill script:

```
python scripts/fill_pdf_form_with_annotations.py <input.pdf> fields.json <output.pdf>
```

A fields.json file may be written in PDF coordinates, signaled by `pdf_width` and `pdf_height`, or in image coordinates, signaled by `image_width` and `image_height`. The fill script auto-detects the coordinate system and handles the conversion.

**Verify the output.** The final step is a visual check. Claude converts the filled PDF to images and confirms that the text has landed where it should:

```
python scripts/convert_pdf_to_images.py <output.pdf> <verify_images/>
```

The same conversion script is used earlier in the workflow to produce page images of the blank form, but here its input is the filled file.